**Odd one: `ephemeral_5m_input_tokens` jumps on turns where Claude runs a web search. Is something invalidating my cache?**

No, that's expected Claude API behavior. When a request already uses prompt caching, server tools such as web search automatically insert a 5-minute cache write after their results. The write lands at a position where you never placed a `cache_control` marker, which is why it looks unexplained, but it is not an invalidator. You're reading the right place: `usage.cache_creation` splits the total in `cache_creation_input_tokens` by TTL (the cache entry's lifetime) into `ephemeral_5m_input_tokens` and `ephemeral_1h_input_tokens`. The automatic write after server-tool results is a 5-minute one, so it belongs to the first of those two fields.